Ordering four Claude models by base price per million tokens (input / output) gives Claude Fable 5.2 at $8 / $40, Claude Opus 5.6 at $4 / $20, Claude Sonnet 5.6 at $2 / $10, and one model from $0.10 / $0.50. Their comparative latencies are moderate, moderate, fast, and fastest, although thinking effort and the lengths of prompt and output determine real response times. The cheapest and fastest of the four is Claude Haiku 5.5.